A newsroom fact-checking bot declares just one tool, `web_search_20260318`, yet its response parser crashes on a block type that looks like code output. The bot never asked to run code.

The block is `code_execution_tool_result`, and the Claude API can return it when another tool in the request lists code execution in its `allowed_callers`. Web search versions `web_search_20260209` and later do that by default. On Claude 4.6 and later models, Fable and Mythos included, these versions support dynamic filtering, in which Claude writes and executes code to filter search results.

The parser needs a case for `code_execution_tool_result` as code execution output. One detail matters inside the block: an `encrypted_code_execution_result` has `encrypted_stdout` instead of `stdout`. Code that assumes a `stdout` field is always present has to allow for that variant.